Setting `additionalProperties` to `false` is required for each object in a Claude structured outputs schema, for JSON outputs and strict tool use alike, and any other value returns a 400 error. As a result, Claude can return only listed keys, so each key belongs in `properties` or in a field of the class or schema passed to the SDK. Some rules differ on Claude 5.5 and earlier models. This schema permits `isbn` and `author` and nothing more:

```json
{
  "type": "object",
  "properties": {
    "isbn": { "type": "string" },
    "author": { "type": "string" }
  },
  "required": ["isbn", "author"],
  "additionalProperties": false
}
```